**Recovering when Claude Code rejects your API provider**

If Claude Code refuses to run because your organization's managed settings don't allow your API provider or endpoint, the instructions for fixing it are in the refusal itself. As a user, look for the steps that follow `To continue:` and carry them out. As the administrator of the `allowedProviders` list, find out which entry is missing or which value needs pinning by reading the lines that start with `Admins:`.